On Monday, a wholesale bakery's order-entry agent refused to start and returned a 400. On Wednesday it started without complaint, then broke when it first tried the ordering system with a mistyped token. The developer wonders why only one mistake was caught early.

Claude Managed Agents detects some problems when a session (one run of an agent) is created and others only later. `sessions.create()` returns a 400 when the environment, meaning the sandbox configuration, uses `limited` networking that blocks a host belonging to one of the agent's MCP servers. That explains Monday.

Two problems pass through `sessions.create()` unnoticed: a wrong credential, and a blocked host that the agent reaches only from the sandbox at run time. Each appears on first use, as on Wednesday. A cheap probe turn that asks the agent to reach the service, sent before the real task, exposes them early.